**A 400 after dropping from `high` to `low` effort between turns**

Suppose a conversation runs at `high` effort with thinking off and a later message switches to `low`. On a Claude model that limits effort without thinking, the Claude API rejects this with status 400: `messages.N: output_config.effort 'low' differs from the 'high' in effect before it; effort cannot change when thinking is disabled on this model. Use effort 'high', or enable thinking.` The leading `messages.N` locates the message responsible for the new `output_config.effort` value.